The Instrumentl integration, listed in the Claude marketplace for nonprofits working with grants, comes with six tools. The listing names them as follows:

```
get_current_account
get_grant
get_match
list_grants
list_project_matches
list_projects
```

Three of these names start with `get_` and the other three start with `list_`.